A volume of 2.5 million messages per month, spread across multiple models, was generated by the users of L'Oréal's internal AI platform. Counted as unique users, they numbered 44,000 monthly, 33,000 weekly and 15,000 daily. L'Oréal deployed Claude across this platform, and the adoption figures were reported in the Claude Platform customer case study on the cosmetics company.